**Resolving `workspace_policy_violation`**

`workspace_policy_violation` on a bucket detach means that the organization's own policy conflicts with the request. It applies to Enterprise Frontier Safeguards (EFS, in beta) when an Admin API request sets `safeguards_storage` to type `internal` and `human_review` to type `enabled` for a workspace that keeps Sealed Safety Data. Either of two rules triggers it: the policy requires customer-owned storage, or it requires Anthropic Human Review to be off. The fix is to change the policy and then send the request.